**I wrote an implementation of an official MCP extension for an SDK, and the maintainers declined my PR. Don't they need it to be conformant?**

They don't. SEP-2133, the Final-status Model Context Protocol proposal created 2025-01-21, gives SDK maintainers full autonomy over extension support. They have no obligation to implement any extension or to accept contributed implementations, and they are solely responsible for implementing and maintaining whichever extensions they choose to support.

Extension support is also not required for 100% protocol conformance, nor for the SDK conformance tiers that were described as upcoming at the time. Declining your contribution is within their rights under this design. The current MCP specification covers any changes since SEP-2133 was finalized.